In the config file of a sheet music marketplace sits a TODO: "find the extra opt-in flag for fan-out jobs." The developer who left it wants an agent to check thousands of listings by spreading them over many helper agents, and he has guessed that this ability has an opt-in string of its own.

No second string needs to be found. The ability is dynamic workflows in Claude Managed Agents, where an agent writes a program that runs many agents and combines their output. The feature is in beta, and exactly one beta header is listed as required:

```text
managed-agents-2026-04-01
```

A beta header gives access to experimental features before they become part of the standard API. He should send this value as written. Turning the feature on or off is a separate step, done with the `workflows` setting (`Workflows` in C# and Go) in the agent's `multiagent` block.